# Comparison: Claude Code plan mode with and without an interactive terminal

Plan mode (`plan`) is meant for exploring a codebase before changing it. Its behavior shifts when bypass permissions are available, and the shift depends on where Claude Code runs.

| | Interactive terminal, bypass permissions available | No interactive terminal |
| :- | :- | :- |
| Examples | A terminal session | `-p` runs, Agent SDK sessions, the VS Code extension's chat panel |
| Plan-mode behavior | Claude can edit files and run most shell commands without a prompt | Plan mode keeps its blocks |
| Also note | By default, explicit ask rules and the critical-path removal check still apply | `--allow-dangerously-skip-permissions` makes `bypassPermissions` selectable later |

A terminal user who has bypass permissions available therefore shouldn't treat plan mode as a barrier against edits.

## Cross-session messages in terminal plan mode

An interactive terminal plan-mode session with bypass permissions available shares two messaging safeguards with `bypassPermissions` mode itself.

First, messages to your sessions beyond this machine still raise the `isolatePeerMachines` approval prompt.

Second, when there is no applicable `crossSessionInbound` value, Claude Code holds an incoming `SendMessage` message from another session until you approve it. This has exceptions: delivery can happen without asking if the sender identifies itself as also bypassing permission prompts. Should you switch out of the permission mode with messages still held, the inbound rules are re-applied, and any held message they now accept is delivered.